**`MEMORY.md` in Claude Code 2.1.348**

`MEMORY.md`, the file used by Claude Code's auto memory, is handled differently as of version 2.1.348. Claude Code no longer presents it to Claude as instructions that must be followed exactly. For rules meant to be strict, the Claude Code changelog directs users to a different file: "put strict rules in `CLAUDE.md`".